Moni is an AI assistant deployed by Lotte Homeshopping, a Korean home shopping operator, and powered by Claude through Sendbird. It gives partner suppliers 24/7 support. According to Anthropic's "The Enterprise AI Transformation Guide for Retail," Moni handles quality assurance (QA) inquiries, validates test documentation, guides partners through regulatory requirements, and provides consistent responses across all interactions.